A teammate agent in Bilal's Claude Code session drafted a plan for restructuring a billing module and then made no progress. The lead agent behaved as if no plan existed. In the teammate's output Bilal found this line:

```text
Failed to write the plan approval request to the lead's inbox — plan not submitted; try again
```

In a Claude Code agent team, the plan approval request is the message by which a teammate submits its plan to the lead. This error means Claude Code couldn't write that message to the lead's mailbox file, so the plan never reached the lead. Nobody rejected it, since nobody received it. The teammate stays in plan mode until a resubmission succeeds, so Bilal should have the teammate submit the plan again.